A translation agency's developer keeps workspace settings in code and wants to release a subtitle-drafting workspace from the agency's bucket without clicking through screens.

The Admin API handles this. The bucket is customer-owned storage for Enterprise Frontier Safeguards (EFS, in beta), and you detach it by updating each workspace separately. In the Python SDK:

```python
import anthropic

client = anthropic.Anthropic()

workspace = client.beta.organization.workspaces.update(
    "wrkspc_01AbCdEfGhJkLmNpQrStUvWx",
    inference_data_privacy={
        "safeguards_storage": {"type": "internal"},
        "human_review": {"type": "enabled"},
    },
    betas=["efs-2026-10-01"],
)
```

Of the two storage fields, this call touches only `safeguards_storage`, and setting it to `internal` makes the workspace leave EFS. If `transcripts_storage` names the bucket as well, add `"transcripts_storage": {"type": "internal"}` to the same request. The `human_review` entry is there because Anthropic can refuse a detach that leaves Anthropic Human Review off. Respond to the workspace's open Safety Cases and wait until they close before running it.